**A Claude Platform user profile shows `restricted`, but that customer's requests are still going through. Is enforcement broken?**

Nothing is broken. `enforcement_status` reads `restricted` whenever at least one enforcement action is open on the profile and none of the open ones is a ban. A restriction limits how Anthropic serves the end customer until it ends, and some of their requests might still succeed in the meantime.

Look at `expires_at` on the entry in `enforcement_actions`. When a restriction has an end date, it might cover only some models, and you don't need to stop serving that end customer. A `null` there means the action has no end date. While any action stays open, Anthropic can still refuse requests that carry the profile's ID.